The server-wide shutoff of dynamic workflows (beta) on self-hosted Claude Managed Agents needs preparation, because a session can't start with an agent that still has workflows while they are off. Before you change the setting, list your agents and find those whose multiagent type is `multiagent_20261001`. Have their owners turn workflows off in each agent's workflow settings. Where a scheduled deployment or a client uses an earlier version of such an agent, ask its creator to switch to the new version.